A US trial lawyer holds documents that the opposing party produced in an earlier case. Her co-counsel abroad holds similar material from a proceeding in a country other than England or the US. Both wonder whether they can reuse what they have.

The `/claim-chart` skill in Anthropic's litigation-legal plugin (repository anthropics/claude-for-legal) addresses both positions when it discusses documents obtained through disclosure or discovery. For the US, the skill says that protective orders and Rule 26(c) may impose restrictions similar to the England & Wales rule that limits disclosed documents to the proceedings in which they were disclosed. Its direction is to check the order. For other jurisdictions, it says similar restrictions commonly apply and the local rule should be checked.

The trial lawyer therefore reads any protective order from the earlier case, and her co-counsel looks up the local rule.